Late on a Friday, an engineer at a wine-subscription shop links a workspace to the company's Google Cloud Storage bucket and receives a 503. He opens the Terraform folder, ready to hunt for a mistake.

The response points elsewhere. On Claude Platform, two Admin API requests for customer-owned storage in Enterprise Frontier Safeguards (beta) can return a 503 with no `error.details.error_code`: the activate request, which asks Anthropic to check the bucket's setup, and the attach request, which connects the bucket to a workspace. From either one, that response means Anthropic couldn't run its check.

He should send the same request again in a few minutes. If the 503 continues, the next step is to contact the Anthropic account team. A check that ran and failed during activation would instead return a 400 with the code `storage_verification_failed`.